An organization that wants to pay for Claude Desktop by token consumption, on a bill from its cloud provider, and without licensing seats, can deploy the app so that every model inference request goes through a provider it has configured itself. This deployment mode is called Claude Desktop on third-party, usually written as Claude Desktop on 3P.